Utkarsh Saxena, CEO of the legal-tech nonprofit Adalat AI, described what its WhatsApp helpline changes with one example: a 15-page court order in English legal jargon that Claude summarizes into three clear paragraphs in Kannada or Hindi. Those paragraphs explain what was decided, what the litigant needs to do and when the next hearing is. "For the first time, a litigant can understand their own case without depending entirely on their lawyer or a paid intermediary," he said. Adalat AI selected Claude Sonnet 4.5 and Haiku 4.5.